`initializeRecording(IMeetingService* meetingService)` is the setup function in the Windows Meeting SDK local recording example of the partner-built Zoom plugin in anthropics/knowledge-work-plugins. It obtains the `IMeetingRecordingController`, the interface that provides local recording, by calling `GetMeetingRecordingController()`. If the pointer is null, it prints an error and returns. Otherwise it also fetches the `IMeetingParticipantsController`, which is needed for permission checks.

```cpp
void initializeRecording(IMeetingService* meetingService) {
    // Get recording controller
    g_recordController = meetingService->GetMeetingRecordingController();
    if (!g_recordController) {
        std::cerr << "Failed to get recording controller" << std::endl;
        return;
    }
    
    // Get participants controller (needed for permission checks)
    g_participantsController = meetingService->GetMeetingParticipantsController();
```